A new server at Fatima's insurance software company was meant to add capacity for coding sessions. She started the process on it, yet the server never showed up next to the others.

Fatima administers a Claude Code self-hosted environment, which runs cloud sessions on runners that the organization deploys inside its own network. It is in public beta on Team and Enterprise plans. When a runner doesn't appear in its environment, there are two things to confirm:

- The host can reach `api.anthropic.com` over HTTPS.
- The environment secret that the runner uses is current.

The runner's log helps her tell the cases apart. On an authentication failure, the runner logs `[runner:fatal]` along with the reason it was rejected, so Fatima searches for that tag and reads the reason.